Developers who want to contribute code of their own at the decision points of a Claude Code session can turn on an interactive learning mode through a plugin. That mode requests meaningful code contributions from the user, and according to its claude.com marketplace listing it imitates a Learning output style that was not shipped. The plugin is named Learning Output Style.